Kwame has started a migration step that launches many agents at once, and he would like to see which parts of the codebase they are touching without reading pages of output.

The map in the code-modernization plugin's live progress pane (early access in Claude Code) shows this. It draws one tile per module, sized by lines of code and grouped by business area, or by directory if no map has been made yet. A tile's colour says how far that module has come, and a legend under the map names the colours in use. When Claude or one of its agents reads a module, its tile lights up blue for a few seconds; when one writes to it, the tile lights up yellow. Kwame can watch the fan-out of agents move across the system.